**How long is "Building with the Claude API", and do I get anything for finishing it? A coworker described it as a quick one-hour intro.**

Your coworker has underestimated it. The Claude Academy course "Building with the Claude API" is listed at 9 hours. That time is spread over 67 lessons, and the course also includes 8 quizzes. As for what you receive, the course offers a completion badge. The length reflects its scope, which goes from setting up authentication with the API through to agent architectures. Note that Claude Academy has marked this course as retiring soon, which matters if you want to spread the 9 hours over a long period.